**Q: Grepping our repo for `ANTHROPIC_API_KEY` turned up nothing. Does that mean our Managed Agents `limited` sandboxes hold no Claude credentials?**

No. That string is one of eight search terms, and a repository is only one location. For the Claude Managed Agents (beta) migration, search the files, repositories, agent prompts and deployments that your sessions use for all of these:

- **API keys and Claude Code routine tokens:** `ANTHROPIC_API_KEY`, `sk-ant-`, `claude_code/routines`
- **Claude API access tokens:** `ANTHROPIC_AUTH_TOKEN`, `ANTHROPIC_PROFILE`, `fdrl_`
- **Self-hosted worker credentials:** `ANTHROPIC_ENVIRONMENT_KEY`, `ANTHROPIC_WORK_SECRET`

Next, go through your vault credentials and look for API keys from any Claude organization. Once you have the keys, trace the code that calls the Claude API from the sandbox with each one.